Amara runs a two-person studio that makes a habit-tracking tool for Claude. While trying it out, she sees a handy way to open her tool's interface, and she starts drafting a welcome guide that tells new users to look for it.

She should check her listing type first. Her tool is an MCP App served by an MCP (Model Context Protocol) server, and what she sees is the app's entry point. She is testing the server as a custom connector, added to Claude by its URL. An MCP App's entry point that appears during custom-connector testing stays hidden for people who install a Community listing of that connector from the Connectors directory. If Amara publishes as a Community listing, her users won't see that entry point, so her welcome guide shouldn't send them to it, even though it shows up in her own test.